Amazon Bedrock and Amazon Bedrock (bedrock-runtime) have different Messages API model lists for adaptive thinking, Claude's per-request reasoning mode. Amazon Bedrock covers Claude Fable 5.1 and 5, Claude Mythos 5.1 and 5, Claude Opus 5.5, 5, 4.8, and 4.7, Claude Sonnet 5.5 and 5, and Claude Haiku 5.5. The bedrock-runtime list drops Claude Mythos 5 and gains six models: Claude Fable 5.2, Claude Mythos 5.2, Claude Opus 5.6, Claude Opus 4.6, Claude Sonnet 5.6, and Claude Sonnet 4.6.